`footerLinksRegexes` is a Claude Code setting, allowed in user or managed settings, that shows clickable badges under the input box when a regex matches turn output. Named capture groups from `pattern` fill `{name}` placeholders in the `url` template. Claude Code URL-encodes each captured value and requires the finished URL to share the template's literal origin, so a capture may supply a path segment or query value but cannot change where the link points.

```json
{
  "footerLinksRegexes": [
    {
      "type": "regex",
      "pattern": "\\b(?<key>PROJ-\\d+)\\b",
      "url": "https://issues.example.com/browse/{key}",
      "label": "{key}"
    }
  ]
}
```